**How to Start a Task in Claude Cowork**

These steps take a task from your list to a running Claude Cowork job.

1. **Open Claude and choose where the context lives.** In the desktop app, pick the folder on your computer that holds the material for the task. If you are not in the desktop app, pick a project instead.

2. **Turn on relevant connectors.** Enable any connectors that hold context the task depends on.

3. **Write a prompt with three parts.** A good Cowork prompt names the deliverable, names the inputs, and names any further specifics or nuances Claude needs to finish the job.

   - For the deliverable, state the format and the length. "A ranked list with notes per candidate" and "a one-page brief" both tell Claude what shape the result should take, and that precision saves you from regenerating the output later.
   - For the inputs, say which folder, which channels, which date range and which application Claude should draw on. Cowork can only be as good as the context you point it at.
   - For the nuances, add whatever you know about the situation that Claude would need in order to do the work correctly.

4. **Answer the clarifying questions.** Before it starts, Claude may ask about anything ambiguous in your objective. Most of these questions are quick: Claude shows a couple of options and you click the one that fits. When none of the options match what you want, type an answer in your own words. Specific answers here produce better output than vague ones.

Once the questions are settled, Claude begins working, and your role shifts to watching its plan and progress.